`build-report.mjs` produces the Claude API skill's full eval viewer. Its per-case table is sortable and shows every metric's score along with side-channel columns. Transcripts are click-through, with tool calls and attachments rendered, and the viewer adds per-round diffs and trend charts. It is usually not there to run, since neither the script nor its `lib/` is extracted with the skill. In that case `build-report-lite.mjs` builds the report.